# Troubleshooting: a retry with `fallback_credit_token` returns 400

**Applies to:** fallback credit on the Claude Messages API, in beta under the `fallback-credit-2026-07-01` header. Fallback credit is a token, returned with some refusals, that bills a retry on another model as if the conversation had been on that model from the start.

**Symptom.** After a refusal, your code resends the request to a fallback model with the token and receives a 400 error with no answer.

**Why it happens.** An error is the default outcome when the token fails. The API doesn't serve the request unless you ask for that behavior.

**What to check**

- *Did the request change?* The prompt, the tools and the thinking blocks have to be identical to those of the refused request. Look for code that rewrites the prompt or rebuilds the tool list between attempts.
- *Is `fallbacks` set?* A retry that carries a credit token can't include the `fallbacks` parameter. Remove it from the retry.
- *How long did the retry wait?* It should be sent within 5 minutes.

**If an answer matters more than the discount.** Replace the token string with an object that selects `best_effort` mode:

```json
{
  "fallback_credit_token": { "token": "<token from stop_details>", "mode": "best_effort" }
}
```

In this mode, a failed token yields a response billed at the normal price.

**Confirming the fix.** Under `best_effort`, receiving an answer doesn't prove that the discount applied. Inspect the retry's `usage` object for `"fallback_credit": { "status": { "type": "redeemed" } }`, which marks a credit that was honored.